**MCP Python SDK: maintainability and testing**

The Model Context Protocol (MCP) Python SDK turns tool creation from a complex schema-writing exercise into plain Python function definitions. Tools written this way are more maintainable and easier to test than hand-written JSON schemas. Claude loses nothing in the exchange: the SDK generates the schema, so Claude still gets all the metadata it needs to use the tools. In version 1, that metadata comes from the `@mcp.tool` decorator and from pydantic `Field` descriptions.